On Monday morning a backend engineer finds that Claude Code no longer uses the preferences he set last week. He asks Fatima, who administers the organization, whether something reset them.

Fatima can check the Compliance API. The activity `claude_code_user_settings_updated` (object `ClaudeCodeUserSettingsUpdated`) is written when a user's synced Claude Code settings are updated or deleted on Anthropic servers.

```
GET /v1/compliance/activities?activity_types[]=claude_code_user_settings_updated
```

The `deleted_all` boolean separates a full reset from an edit: it is true when the user's whole synced settings store was deleted in one request. The optional `keys_written_count` reports how many settings entries were created or updated, and the optional `keys_deleted_count` reports how many entries were removed. A record with `deleted_all: false` and `keys_deleted_count: 2` would tell Fatima that two entries were removed, with no one-request deletion of the whole store.